**A photo editor with three hundred commands**

Each filter, crop and export action in a desktop photo editor is exposed to Claude as its own tool, about 300 in all. The developer wants every call to carry arguments that the editor can run without patching, so she plans to flag the whole set for schema checking.

The feature for that is strict tool use in the Claude API: setting `strict: true` on a tool holds its inputs to its schema. On Claude Opus 5.6 and Claude Sonnet 5.6, a request can have up to 256 strict tools, so 300 is over the limit.

Because the limit applies per request, the editor can send only the strict tools relevant to the current screen. It can also merge related actions into one tool with an `enum` parameter, such as a single filter tool listing the filter names.